**Set Plugin Installation Setting with curl**

Set Plugin Installation Setting, in the Plugins API for Claude Enterprise organizations, can be called with curl as shown below. This request makes the organization-owned Plugin in `$PLUGIN_ID` required for `$TARGET`, which is `organization` or an RBAC Group's ID. `$ANTHROPIC_API_KEY` holds an Admin API key with the `write:plugins` scope.

```bash
curl https://api.anthropic.com/v1/organizations/plugins/$PLUGIN_ID/installation_settings/$TARGET \
    -H 'Content-Type: application/json' \
    -H 'anthropic-version: 2026-10-21' \
    -H "Authorization: Bearer $ANTHROPIC_API_KEY" \
    -d '{
          "installation_preference": "required"
        }'
```